**Splitting Claude API output into thinking and everything else**

*How do I see what share of a reply went to reasoning? Do I add that number to the output count?*

Read `usage.output_tokens_details.thinking_tokens`, and don't add it. The value is a portion of `usage.output_tokens`, already contained in that total.

```json
{
  "usage": {
    "input_tokens": 64,
    "output_tokens": 505,
    "output_tokens_details": {
      "thinking_tokens": 163
    }
  }
}
```

Here 163 of the 505 output tokens went to thinking, roughly a third. Summing the two would count the thinking twice.

Streaming code needs one precaution: the Claude API sends `output_tokens_details` only in the final `message_delta` event. A handler that looks for it in earlier events finds nothing, so record the breakdown when that last event arrives.